The request requirements for Claude Sonnet 5.6 (`claude-sonnet-5-6`) on the Messages API consist of five rules, and breaking any one can return a 400 error. First, `thinking` is either omitted or set to type `"adaptive"`. Second, when thinking blocks are sent back, everything before them stays unchanged. Third, tool choice is `auto` or `none`. Fourth, the sampling parameters `temperature`, `top_p`, and `top_k` are omitted. Fifth, `messages` doesn't end with a prefilled assistant turn.